**`status` on an `OrganizationInvite`**

The `status` field of the Claude API's `OrganizationInvite` object gives the state of an invitation to join an organization. It takes one of four string values: `accepted`, `deleted`, `expired` or `pending`. The object, with this field, is what the Create Invite endpoint (`POST /v1/organizations/invites`) returns. This excerpt shows the field in a response:

```json
{
  "id": "invite_015gWxCN9Hfg2QhZwTK7Mdeu",
  "status": "pending",
  "type": "invite"
}
```